Not every flag from risk detection in Claude Managed Agents is correct, and a mistaken one can be dismissed. The decision is final, since no undo exists for it. An administrator who has checked the evidence and found the flag to be in error locates the row for that session and opens its menu, shown as ⋯. The item to click in that menu is **Dismiss session**.